**Console or API for switching on EFS?**

*Is enabling EFS on a workspace we already have an API-only thing? I'd prefer clicking through it, but I don't know what the form will ask.*

Both routes exist for Enterprise Frontier Safeguards (EFS): the Claude Console and the Admin API. In the Console, open the workspace's **Data retention** page and select **Enterprise Frontier Safeguards**. Choose your bucket for both storage settings, choose your key if you use one, and save. The page may ask about your end users; give the same answer as when you create an EFS workspace.

The Admin API also requires the same bucket in both storage fields. Neither route covers the Default Workspace or a workspace on Legacy zero data retention.